A teammate at a wedding-photography marketplace asks which lines to scrub before circulating the Helm settings that connect Claude to the booking tools. In a Claude Enterprise MCP tunnel install, `values.yaml` holds no token. It refers to Kubernetes Secrets by name and identifies the tunnel:

```yaml
tunnel:
  id: tnl_01...
  domain: abc123.tunnel.anthropic.com
  connectTokenSecret: tunnel-connect
certificates:
  setupTokenSecret: tunnel-setup
```

`tunnel.id` and `tunnel.domain` are the **Tunnel ID** and **Domain** that an Owner copies in claude.ai. `tunnel.connectTokenSecret` names the Secret with the connect token, which the tunnel client connects with. `certificates.setupTokenSecret` names the Secret with the setup token, which lets the setup component add a certificate authority (CA) through the tunnel certificate API, in beta. An Owner creates a setup token only when the engineer doesn't use their own certificates. The token values are stored separately, in those Secrets.